A procurement analyst receives a finished review of a supplier's AI terms and thinks the quickest route is to forward the whole document to the supplier's sales contact.

The report template of the `/vendor-ai-review` skill, in Anthropic's `ai-governance-legal` plugin (`anthropics/claude-for-legal` repository), warns against that at the top. It opens with a work-product header that differs by role, taken from the plugin config's `## Outputs`, followed by a notice. The notice says the review derives from vendor contract terms that are typically confidential under NDA and may itself be privileged. The review inherits the confidentiality and privilege status of those underlying terms.

Distributing it beyond the privilege circle, for example by forwarding it to the vendor or sharing it in an open channel, can waive privilege and breach the NDA. The notice ends: "Mark, store, and route accordingly."